**Validating a directory that is both plugin and marketplace**

A directory can contain both `.claude-plugin/plugin.json` (a plugin manifest) and `.claude-plugin/marketplace.json` (a marketplace manifest). From Claude Code v2.1.289, validation covers the two files; earlier releases validated such a directory only as a marketplace. A directory with just one of the files is checked against that one. In marketplace results, a prefix such as `plugins[1] plugin.json → json: ...` gives the index of the entry whose own manifest has the problem. The command that does all this is `claude plugin validate`.